One Developer API key can serve more than one workspace on the Claude API, provided each request says which workspace it is for. The request carries that information in a header named `anthropic-workspace-id`. To get a key that behaves this way, create it in the Claude Console and set **Scope** to **Organization** instead of a single workspace.